**Our orchestrator swaps dozens of old messages for a short digest partway through a long job. How does Claude know how much of its token allowance is already gone?**

It doesn't unless you tell it. Task budgets, a beta feature of the Claude API (header `task-budgets-2026-03-13`), give Claude a token countdown for an agentic loop. When your own code summarizes or rewrites the history between requests, the server keeps no record of what was spent before that rewrite, and the countdown goes back to `total`. The fix is the optional `remaining` field of `task_budget` in `output_config`. Send it on the next request and the countdown picks up where it stopped. This applies to rewrites done by your client. Server-side compaction during a turn does not reset the budget.